Halfway through a long session building a company profile, a strategy analyst worries that figures fetched near the start may be lost or blurred by the time the document is written. The S&P Global tear-sheet skill (GitHub repository anthropics/financial-services) addresses this by saving data to disk as it arrives. Before any data is pulled, the skill tells Claude to create a directory for intermediate files:

```bash
mkdir -p /tmp/tear-sheet/
```

After each query step, Claude is to write the retrieved data immediately to the intermediate file or files named in the query plan, the list of retrieval steps in the audience's reference file. The instruction says not to defer these writes. Its stated reason is that "data written to disk is protected from context degradation in long conversations."